**A 429 or 529 that the retry watchdog leaves alone**

Some `429` and `529` responses end the retries even though `CLAUDE_CODE_RETRY_WATCHDOG` tells Claude Code to keep going through capacity errors. For requests outside fast mode, starting with v2.1.311, a response explicitly marked as not retryable stops the attempts, unless the API was unable to check the user's usage credits, in which case another attempt still follows. The mark that Claude Code looks for is the `x-should-retry: false` header on the response.